**Q: I left a really long Claude Code conversation open over lunch, and when I came back it seemed to have been summarized without my asking. What did that?**

That is most likely idle compaction. When you step away from a long conversation, Claude Code can compact it, so that your next message sends a summary rather than the whole conversation. The `idleCompaction` setting controls it. It's a Boolean, defaults to `true`, and works in user, project, local or managed settings on Claude Code v2.1.290 or later. Not every conversation qualifies. Conditions include a context that has reached the token threshold (200,000 by default) and about an hour since the last request. To disable it:

```json
{
  "idleCompaction": false
}
```